Claude Cowork delivers finished deliverables rather than drafts that need another pass, Anthropic's deployment guide claims under the heading of quality. Its examples include a financial model with formulas that tie and a competitive teardown with cited sources. The guide says the numbers and names in such work come straight from where they are kept, because Cowork pulls directly from systems of record such as Google Drive, Excel, PowerPoint, Slack and Teams.